**Adding your own code or splitting off a subtask**

When you need code of your own to execute at a key moment in an agent's lifecycle, the Claude Agent SDK feature to reach for is hooks. When part of the job is a focused subtask better given to a specialized agent, the feature that spawns one is subagents. The Agent SDK, available for TypeScript and Python, carries both over from Claude Code.